A machine learning engineer at a small logistics company has been asked to build a demand-forecasting model, train it, and put it into service on AWS. She already writes most of her code with a coding assistant, and she wants it to bring AWS machine learning knowledge to every stage of that job.

The Claude plugin marketplace on claude.com lists a plugin aimed at this kind of work, called SageMaker AI. According to its listing, the plugin helps users "build, train, and deploy AI models" by bringing deep AWS AI/ML expertise directly into their coding assistants, and it covers the surface area of Amazon SageMaker AI. Those three stages match her assignment.

She can find the plugin at https://claude.com/marketplace/plugins/sagemaker-ai. That page has an install option and a "View source" link for the plugin's source.